# Worked Example: A First Triage with the ai-governance-legal Plugin

An in-house lawyer has just finished the cold-start interview of the ai-governance-legal plugin, published in the `anthropics/claude-for-legal` repository. The cold-start-interview skill suggests beginning with one real use case from the backlog, since that is the quickest way to get a feel for the use case registry, the team's table of AI uses and their approval status. The backlog holds a product manager's request to add an AI feature.

**Preparation.** The skill advises connecting a research tool before this first triage. With one connected, the plugin verifies citations against a current database; without one, it marks every citation as unverified. The lawyer works in Cowork and so opens Settings → Connectors. A colleague using Claude Code would instead authorize the tool when a skill prompts for it.

**Triage.** The lawyer runs:

```
/ai-governance-legal:use-case-triage
```

The command compares the proposed feature with the registry and places it in one of three categories: approved, conditional or not approved.

**If an assessment is needed.** Should a use case prove high-risk and call for an AI impact assessment (AIA), the matching command is:

```
/ai-governance-legal:aia-generation
```

It runs a structured AIA that includes a regulatory classification and recommended conditions.

**If a privacy plugin is also configured.** In that situation the interview has Claude observe that PIAs (privacy impact assessments) and AIAs often cover the same ground. Once both plugins are calibrated, Claude can flag a use case that needs both kinds of assessment.

The plugin's README states that every output is a draft for attorney review and not a legal conclusion, so the lawyer reviews, verifies and decides on the triage result.